**Are the Foundation Scoping tools in Litera's Claude connector all about budgets? I thought every one started with "budget".**

Most do, but not all. The Litera connector for Claude has ten Foundation Scoping tools, each prefixed `foundation_scoping__`. Seven begin with `budget` after the prefix, and three do not:

```
foundation_scoping__budget_search
foundation_scoping__budget_get_summary
foundation_scoping__budget_get_details
foundation_scoping__budget_get_categories
foundation_scoping__budget_get_progress
foundation_scoping__budget_get_total_realised_value
foundation_scoping__budget_get_warnings
foundation_scoping__client_search
foundation_scoping__matter_search
foundation_scoping__get_nomenclatures
```

That mix fits what Foundation Scoping is for: finding budgets, reviewing their summaries, details, categories, and spend against budget, and looking up clients, matters, and scoping codes. Note the spelling "realised" in one name. Using these tools requires the matching Litera Foundation product.